EFS protects Messages API requests, whatever the model, as long as they are made in a workspace configured for it. Enterprise Frontier Safeguards, Anthropic's Zero Data Retention beta for eligible organizations, does not reach data that Claude Platform features store for their own use, and this limit holds even within a Messages API request. Examples outside its coverage are code execution containers, Files API uploads, Batch API results, and Claude Managed Agents sessions.